"Which package do I install to check these signatures?" asked the lone developer at a public aquarium, whose Python service approves staff requests to Claude.

None is required. Calls from Inference hooks, a feature limited to Claude Enterprise organizations, are signed with HMAC-SHA256, and an AI security server can verify them without extra libraries wherever the standard library has HMAC. In Python, `key` is the decoded secret, `body` is the raw bytes, and the other names hold the `webhook-id`, `webhook-timestamp` and `webhook-signature` headers:

```python
expected = b"v1," + base64.b64encode(
    hmac.new(key, f"{message_id}.{timestamp}.".encode() + body, hashlib.sha256).digest()
)
return any(
    hmac.compare_digest(expected, candidate.encode())
    for candidate in signatures.split()
)
```

The comparison uses bytes deliberately, since `compare_digest` raises on `str` input that contains non-ASCII characters. Teams that prefer a package can use the Standard Webhooks project's verification libraries, which cover most languages.